During a long automated attack on a bound in coding theory, one worker happens to prove a side result stronger than anyone asked for. The engineer who started the run wants to know where that result will end up if it never becomes the main target. In `/math-proof:siege`, the multi-agent skill of the math-proof plugin for Claude Code, a judge sub-agent maintains a ledger of claims marked PROVED, REFUTED or OPEN, with one claim tagged [GOAL] as the headline. The judge's plan brief says that stronger or further results it does not adopt as the goal stay in the ledger as ordinary PROVED or OPEN lines. In the written proof they belong in the section called "Other routes". The engineer should look there, and in the ledger, for the side result.